**Q: For my local MCP server I passed credentials with `env`. Now I'm adding a remote one by URL in the TypeScript Claude Agent SDK, and I figured the token goes in `env` again. Right?**

Remote servers take a different field. For HTTP and SSE MCP servers, authentication goes in `headers` within the server's configuration:

```typescript
options: {
  mcpServers: {
    "secure-api": {
      type: "http",
      url: "https://api.example.com/mcp",
      headers: {
        Authorization: `Bearer ${process.env.API_TOKEN}`
      }
    }
  },
  allowedTools: ["mcp__secure-api__*"]
}
```

The `Authorization` header is built from the `API_TOKEN` environment variable. Because the server is registered as `secure-api`, the entry `mcp__secure-api__*` in `allowedTools` auto-approves all of its tools. An SSE server accepts `headers` the same way, with `type: "sse"`.